**Q: To turn on a Claude API beta from PHP, I was going to add `anthropic-beta` to `extraHeaders`. Is that the way to do it?**

Use the `betas` parameter instead. The Anthropic PHP SDK does let you add or replace request headers through the `extraHeaders` option of `RequestOptions::with()`, so your plan looks natural, but betas have their own route. Call the beta method and pass the betas you want through that method's `betas` parameter, leaving the `anthropic-beta` header out of your extra headers. The "Beta headers" guide has more on sending betas.